# Planning memo: one tutoring app, two kinds of Microsoft Foundry

**To:** platform team
**Subject:** model choice for background compaction

Our tutoring sessions run long, and we want summaries produced without making students wait. Background compaction does this: the compaction request runs while the conversation continues, and the summary block is swapped in once it arrives. It is in beta through the Messages API and needs the `compact-2026-09-04` beta header.

**The catch.** "Microsoft Foundry" covers two hosting arrangements with unequal support for this feature.

Hosted on Azure, seven models are supported: Claude Haiku 5.5; Sonnet 5, 5.5 and 5.6; and Opus 4.8, 5 and 5.5.

Hosted on Anthropic, those seven are joined by ten others: Claude Sonnet 4.6; Opus 4.6, 4.7 and 5.6; Fable 5, 5.1 and 5.2; and Mythos 5, 5.1 and 5.2. Claude Models on Google Cloud (Google managed) supports exactly the same 17.

**What this means for us.**

- The prototype uses Claude Opus 4.7. It is covered on Anthropic-hosted Foundry and on Google Cloud, but it is not listed for Azure-hosted Foundry.
- Claude Opus 4.8 or Sonnet 5.6 would be covered on all three.
- A Fable or Mythos model would exclude the Azure-hosted option.

**If we add platforms later.** The beta also runs on the Claude API, Amazon Bedrock, Amazon Bedrock (bedrock-runtime) and Claude Platform on AWS. Model support is set per platform, so a choice that works on Foundry has to be rechecked for each one.

**Recommendation.** Move the prototype to Claude Opus 4.8 before committing to a hosting arrangement.